Passing `user_ids[]` (1–10 values) to List chats in the Claude Enterprise Compliance API switches on the user-filtered listing, which fits a legal hold on named custodians, the users whose chats are held. This listing always sorts by `created_at` and answers `order_by=updated_at` with a 400 error. It pages with `after_id` and `before_id`, and only this form accepts `project_ids[]`.

```bash
curl --fail-with-body -sS -G \
  "https://api.anthropic.com/v1/compliance/apps/chats" \
  -H "x-api-key: $ANTHROPIC_COMPLIANCE_ACCESS_KEY" \
  -H "anthropic-version: 2026-10-21" \
  --data-urlencode "user_ids[]=user_01WxYzAbCdEfGhJkMnPqRsTu" \
  --data-urlencode "created_at.gte=2025-06-01T00:00:00Z" \
  --data-urlencode "limit=100"
```